Ahead of tax season, a bookkeeping SaaS expects its receipt-reading traffic to triple. The backend lead wants the capacity dashboard to show the company's actual Claude throughput ceilings instead of figures pasted from an old wiki page.

Claude Platform's Admin API reports organization rate limits at `GET /v1/organizations/rate_limits`. In the Python SDK (releases from August 26, 2026 on), the call is `client.beta.organization.rate_limits.list(model=..., group_type=...)`, and the CLI equivalent is `ant beta:organization:rate-limits list`.

```python
for limit in client.beta.organization.rate_limits.list():
    print(limit)
```

This list is paginated, so the dashboard should page through it rather than assume one response; the Python iterator does that automatically. On API version `2026-10-21`, responses drop the `group_type` field without an error and carry `group.type` instead, while the `group_type` query parameter stays unchanged.